A sales representative complains that Claude's email search came back with the wrong thread, and the support analyst hopes the telemetry shows what was searched for. She finds the record, sees `outlook_email_search`, and finds no query or result text. She considers changing `otlpContentCapture` to get more.

That change would not help. For the local Microsoft 365 connector, the server that Claude Desktop on 3P runs on the user's device, each approved tool call produces a `builtin_m365_call` event. The event gives the tool's name in its `m365_tool` attribute, but it carries neither the tool's arguments nor the text of its result, whatever `otlpContentCapture` is set to. The record tells her which tool was called, by which user, and with what `status`. It reaches the OTLP collector when `otlpDesktopLogLevel` is `info` or `debug`.